**What it costs to profile a Claude workload before a cost search**

One or two cheap eval runs on the app's old Claude model, at an effort level other than the baseline's, are the new spending needed to measure effort sensitivity. The other two workload signals require no extra runs, since turns per task and output-token share can be read from transcripts of the baseline repeats that were already run to measure eval noise. In an eval-driven cost-reduction search, these readings together make up the round-0 diagnostic.